A chip-design team has two unusual jobs for Claude. One is a single, very hard question about a timing failure that deserves the deepest analysis possible. The other is an agent that works through a verification suite for hours.

The two highest levels of the effort parameter (`output_config.effort` in the Messages API, which controls token spending) map to these jobs. `max` is absolute maximum capability, with nothing constraining token spending except the output token limit. It targets tasks needing the deepest possible reasoning and most thorough analysis, like the timing question. `xhigh` is extended capability for long-horizon work: agentic and coding tasks that run over 30 minutes with token budgets in the millions, like the verification agent.

Both levels are available on most models, and Claude 4.7 and later support both. These descriptions are a general guide, and a model's own recommended levels take priority where they differ.